An SMTP address written as `smtp.example.com:587` has to be separated into two parts before a self-hosted Claude Managed Agents server can use it for risk detection emails. The part before the colon, which may be a hostname or an IP address, goes in `mail.host`, and that setting takes no port. The number after the colon goes in `mail.port`. When the number is `587`, you can omit `mail.port`, since that is its default.